**MCP login broke after a Claude Code update. Provider only accepts one specific port. Fix?**

Set the port yourself with `--callback-port`. Signing in to an MCP (Model Context Protocol) server from Claude Code uses a local port, and version 2.1.341, released December 9, 2026, changed how MCP sign-in picks it. For a provider that accepts only one port, the guidance with that release was to specify it explicitly. Give `--callback-port` the port number your provider accepts, so that sign-in doesn't depend on the port Claude Code would choose.